A help-desk lead is deciding whether a Windows automation plugin covers enough ground for her team, whose day mixes clicking through programs, running scripts, moving files and checking running processes. She wants the full inventory before she tries it.

Windows-MCP, an MCP server that enables Claude to interact with Windows OS, provides 18 tools. They are App, PowerShell, FileSystem, Screenshot, Snapshot, Click, Type, Scroll, Move, Shortcut, Wait, Scrape, MultiSelect, MultiEdit, Clipboard, Process, Notification and Registry. Reading the names against her team's work, she finds Click, Type and Scroll beside the point-and-click tasks, PowerShell beside the scripts, FileSystem beside the file handling and Process beside the process checks. The Windows-MCP page in the Claude marketplace shows all 18 names under its Tools heading.